# Troubleshooting: a control is configured, but nothing was blocked

**Symptom.** An organization uses Inference hooks (its own endpoint returns verdicts on prompts) or blocks Microsoft Purview sensitivity labels, yet something went through.

**First step.** Fetch the enforced state from the Compliance API:

```bash
curl https://api.anthropic.com/v1/compliance/organizations/$ORGANIZATION_ID/settings \
    -H 'anthropic-version: 2026-10-21' \
    -H "Authorization: Bearer $ANTHROPIC_COMPLIANCE_API_KEY"
```

**Checks in `inference_hooks_configuration`.** If the setting is absent, no prompt is inspected. If it is present, look at these fields:

1. `shadow_mode` is true. Verdicts are only recorded and requests are never blocked, regardless of `fail_mode`.
2. `fail_mode` is `fail_open`. A request that received no verdict was allowed; `fail_closed` is the value that blocks such requests.
3. `rbac_inclusion_enabled` is true. Inspection covers only members of selected custom roles. A request that is not tied to a member, for example one sent with an API key, is skipped.
4. `validate_prompts` is false. This field decides whether prompts are inspected while `enabled` is true, and while it is false, `validate_tool_calls` is false as well.
5. `validate_tool_calls` is false. The tool calls of an inspected request do not wait for a verdict before they run.

**Checks in `purview_blocked_sensitivity_labels`.** Find the label by its `label_id` (its ID in Purview) and `entra_tenant_id` (the Microsoft Entra tenant it belongs to). A listed label may still not be blocked where label blocking is not available. The opposite surprise also occurs: the list holds only this organization's own labels, so a label blocked for the same tenant in another way, such as by another organization, does not show up.